**Who does what: the skill, the lawyer and the manager**

The `/termination-review` skill in Anthropic's employment-legal plugin divides the work of a termination among several parties and states plainly which parts it will not take on.

| Task | The skill's part | Left to others |
|---|---|---|
| The termination decision | Checks the decision | The skill does not make it |
| The conversation with the employee | None | The manager has it |
| Release and jurisdiction rules | Researches and cites every rule at the time of review | Rules are not stated from memory |
| Litigation risk | Reduces it by catching the obvious problems | No guarantee against a lawsuit is given |
| What happens next | Presents a decision tree of options | The lawyer picks |

The last row describes how each review ends. Claude is told to close with a next-steps decision tree following the `## Outputs` heading of the plugin's configuration file, `CLAUDE.md`. The defaults are five branches: draft the X, escalate, get more facts, watch and wait, or something else. The skill calls these "a starting point, not a lock-in," and asks Claude to adapt them to whatever the review has just produced. In the skill's words, "The tree is the output; the lawyer picks."

The skill also makes a claim about when legal input pays off. It tells non-lawyer users that employment is one of the practice areas where a short consult before the termination meeting consistently outvalues defending a claim after the termination.